Before signing off on a design, the architect of a manufacturing-training platform asks one question. The plan resends declined bulk requests to a second Claude model, and the company hasn't yet chosen between Amazon, Google, Microsoft or going direct. Does the choice matter?

For availability, it doesn't. Retrying refused batch requests, where results that are `succeeded` with the stop reason `refusal` are gathered and sent to another model in a second batch, is marked stable on seven platforms:

- Claude API
- Amazon Bedrock
- Amazon Bedrock (bedrock-runtime)
- Claude Platform on AWS
- Claude Models on Google Cloud (Anthropic managed)
- Claude Models on Google Cloud (Google managed)
- Microsoft Foundry

That covers all four directions under consideration, with three entries on the Amazon side and two on Google Cloud. The design still has to include the retry step itself, because Claude batches have no server-side fallback.